A reader who wants to structure a Claude skill (a workflow taught to Claude once and applied consistently) can find the technical requirements and best practices in one Anthropic document. The same document explains testing, iterating on and distributing skills, and it describes common troubleshooting patterns. Patterns for standalone skills, for MCP-enhanced workflows and from different use cases where they have worked are included too. All of this is in "A complete guide to building skills for Claude," dated January 29, 2026.